The task-management skill of Anthropic's productivity plugin sets writing conventions for entries in `TASKS.md`. Task titles are bolded for scannability. A task that is a commitment to someone includes "for [person]". A deadline is written as "due [date]", and a waiting item carries "since [date]". Additional context is placed in sub-bullets beneath the task.